Gamma's listing in the Claude marketplace makes three claims about control and output. The plugin works in 60+ languages. Users can set the tone of the content and its level of detail. Finished work can be exported to PDF or PPTX. The listing adds that all of this happens "without leaving your workflow in Claude." Gamma creates presentations, documents, social media posts and websites with AI.